**I assumed each Claude Enterprise setting was independent, so we could handle them in whatever order suits us. Am I wrong about that?**

That assumption doesn't hold. The five Claude Enterprise rollout decisions (Structure & Identity, Access, Governance, Spend, and Visibility) depend on each other, and a change to one setting can cascade across the others. For that reason, the Claude Academy course "Deploying Claude Enterprise with Confidence" walks through them in the order of those dependencies. One of the course's stated goals is that you learn to read how the decisions connect and predict how changing one setting affects the rest. Each decision lesson also closes with a step called "if you change this later."